**Questions and answers about what GetYourGuide offers through Claude**

*What is GetYourGuide in the context of Claude?*
It is a tours and activities plugin with its own page in the Claude marketplace on claude.com, from which it can be added to Claude.

*How many tools does the plugin list, and what are they called?*
The page lists exactly one tool. Its name is `search_activities`, written in lowercase with an underscore between the two words.

*Which kinds of experience does GetYourGuide say it covers?*
Four categories are named in the listing: culture, food, adventure and nature. The phrase "and more" follows them, so GetYourGuide does not present the four as a complete list.

*Is the offer limited to famous sights?*
By GetYourGuide's account it is not. The listing runs "From iconic landmarks like the Colosseum and Eiffel Tower to hidden local gems", which puts well-known monuments at one end and lesser-known local places at the other.

*Does the listing mention guided tours?*
Yes. GetYourGuide advertises tours led by expert guides and gives Paris, Dubai, New York and Berlin as sample cities, adding "and beyond" to show that other places are covered too.

*What does GetYourGuide promise along with those tours?*
The marketplace listing attaches two features to the expert-guided tours: insider access and flexible booking options.